**"My key can edit groups, so can it edit the roles too?"**

It cannot. A developer whose Enterprise Admin API key creates and renames Claude Enterprise groups might expect similar power over the permissions that a role grants. The group-writing scope, `write:rbac_groups`, does not extend that far: the Admin API only reads an organization's custom roles. Anyone who needs one changed does it in claude.ai organization settings, and the API can then be used to look at the result.